**Waiting for a Claude message batch to finish in Rust**

After submitting work to the Message Batches API, a program using the Claude API Rust SDK waits by polling, meaning it asks for the batch's state repeatedly with a pause between requests. The batch variable is declared `mut` so that each `retrieve` call can overwrite it. Polling stops once `processing_status` equals `MessageBatchProcessingStatus::Ended`.

```rust
let batches = client.messages().batches();
let mut batch = batches.create(requests).await?;

while batch.processing_status != MessageBatchProcessingStatus::Ended {
    tokio::time::sleep(std::time::Duration::from_secs(60)).await;
    batch = batches.retrieve(&batch.id).await?;
}
```